# Annotated draft: organization instructions that manage consumption in Claude Enterprise

Organization instructions are standing guidance that a Claude Enterprise admin adds to every Claude conversation in the organization. They work like a system prompt expressing the team's norms, best practices and guardrails. Their advantage over a policy document is timing: the guidance appears in the product while someone is working, so behavior changes without extra friction.

An illustrative draft:

```
Before generating an HTML dashboard, confirm with the user that they want one.
Our usage guidelines are on the team wiki; point users there when relevant.
Our default model in chat is Sonnet. Complex coding workflows need Opus.
```

**Line 1** targets a token-intensive output format. If dashboards are spreading through threads where something simpler would do, a confirmation adds a lightweight check. Users who need a dashboard still get one.

**Line 2** steers people to internal resources. A wiki, best-practices docs or usage guidelines can be referenced directly, and Claude surfaces them when relevant, so users don't reinvent that context each time.

**Line 3** reinforces model selection norms by naming the default and the workflows that call for a different model. Adjust it to your own settings. The Anthropic recommended default is Sonnet for chat and the unified Claude experience but Opus for Claude Code and Claude Cowork, which is why the draft says "in chat."

Pair the instructions with one rule in your user education: when in doubt, start on the organization's default model, then switch during the conversation if more depth is needed.